**The agent loop in Claude Managed Agents**

The agent loop is the stage of Claude Managed Agents (beta) in which Claude determines which tools to use, based on the message that the user sent. The service runs this loop after provisioning a sandbox for the session, a running agent instance within an environment. Tool calls that come out of the loop, such as file writes and bash commands, run inside that sandbox. For a request to create a Python script and save its results, an agent might write the file, run it with bash, and then verify the output file.